A backend engineer is designing a Zoom app that reacts to many kinds of activity. He intends to create one subscription per event type and open a live connection from each of two servers. The Zoom plugin's rate-limits reference in Anthropic's knowledge-work-plugins repository lists limits that affect both ideas.

A Zoom application can have a maximum of 10 event subscriptions, but there is no limit on events per subscription, so several event types can be grouped into one. The event subscription API has the Heavy rate limit, one of Zoom's four endpoint categories alongside Light, Medium and Resource-Intensive. Over WebSocket, only 1 subscription connection is allowed at a time, and a new connection closes the previous one. If his second server connected, it would close the first server's connection.